Halfway through drafting a plan to undo last week's upgrade, a site reliability engineer at a podcast-hosting service lists what could change: server version, database, configuration. Her transcript-tagging agents run on self-hosted Claude Managed Agents, and the deployment uses workload authorization grants. The draft doesn't mention them.

It should, and near the top. A rollback, which returns the deployment to the release it ran before the upgrade, carries two risks for grants. It can lose their credentials. It can also bring back access that the team has removed.

Grants have rollback rules of their own for this reason. Anyone who uses workload authorization grants reads those rules before going any further with the rollback, so the engineer makes that a step ahead of choosing between redeploying the old release and restoring a backup.